"My test passes, so I'll ignore the warning," wrote a Claude Haiku 4.5 agent fixing time-zone handling in a shift-scheduling app. The warning came from the stronger model it had just consulted through the advisor tool (beta, tool type `advisor_20260301`).

Anthropic's Haiku coding system prompt block rejects that reasoning. The executor, meaning the model doing the task, gives the advice serious weight and adapts in two cases: a step it followed fails empirically, or primary-source evidence (the file says X) contradicts a specific claim. A passing self-test is neither; it shows the test doesn't check what the advice is checking.

When data already retrieved points one way and the advice another, the executor should not silently switch. It makes one more reconcile call:

```text
I found X, you suggest Y, which constraint breaks the tie?
```

The block suits predominantly coding workloads and costs accuracy on lookup-heavy work.